An Inference hooks file check (beta, Claude Enterprise) runs at attach time. The file's details go to the organization's AI security server when the member attaches the file on claude.ai, not when the member sends the message. Organizations that use file checks should tell their members about this timing.